**Two files, two audiences: README.md and CLAUDE.md in the Email Agent demo**

The Email Agent demo in Anthropic's claude-agent-sdk-demos GitHub repository is a demonstration email client powered by Claude and the Claude Code SDK. Its `email-agent` folder holds a README that walks a person through setup and a CLAUDE.md project file that gives instructions to Claude. The two documents treat the project's tooling differently.

| | `email-agent/README.md` | `email-agent/CLAUDE.md` |
|---|---|---|
| Runtime | Bun, or Node.js 18+ | Bun only |
| Installing dependencies | `bun install`, or `npm install` | No command is given |
| Running the app | `bun run dev`, or `npm run dev` | No command is given |

The README leaves the choice of runtime open. It lists the Bun runtime first among the prerequisites, accepts Node.js 18+ as an alternative, and shows the npm equivalent as a comment beneath each Bun command:

```bash
bun install
# or npm install
```

CLAUDE.md removes that choice for Claude. Its rule reads "always use bun in this project", and it names no exception. A developer who follows the README may therefore install with npm, while the instruction that Claude is given points to Bun in every case.

The project file carries only one other line, which concerns where things are kept: "the subagents are in @agent/.claude/agents". That line directs Claude to the `agent/.claude/agents` directory for the demo's subagents, and it writes the path with a leading `@`.

The README also sets a limit that applies whichever runtime is chosen. Anthropic states there that the application is a demo intended for local development only and that it should not be deployed to production or used at scale.